# Project tag keys in the Claude Admin API

A project tag key is a name that can appear in a project's `tags`. An organization retrieves its set of these keys through the List Project Tag Keys endpoint, `GET /v1/organizations/apps/project_tag_keys`, which orders them newest first.

Two conditions govern who can call it. The first concerns the organization: the Admin API for project tags is in beta for eligible Claude Enterprise organizations, and a request from an organization without access to project tags returns `404`. The second concerns the credential: the endpoint accepts an organization-level Admin API key that holds the `read:project_tags` scope. Each request must also include the beta header `anthropic-beta: ce-project-tags-2026-10-09`.

A successful response has two top-level fields. The `data` field is an array of `BetaProjectTagKey` objects, the tag keys on the current page, with the most recently created key at the front. The `next_page` field is an opaque cursor, meaning a string that the caller passes back to get the following page without interpreting it. When no more results remain, `next_page` is `null`.

Three fields establish the identity of each `BetaProjectTagKey`:

- `type` names the kind of object and is always `project_tag_key`.
- `id` is the tag key's identifier, a string prefixed `tkey_`.
- `key` is the key's name, written as it appears in a project's `tags`.

The difference between `id` and `key` matters when matching results against projects. A program that looks at a project's `tags` and wants the definition behind one of them compares the name with `key`, since that is the field holding the name used there. The `tkey_` value in `id` identifies the tag key object itself.